No beta opt-in is needed to store files for Claude from TypeScript; the requirement is a recent enough SDK. With `@anthropic-ai/sdk` at 0.119.0 or newer, an ordinary `Anthropic` client handles files without any extra header, since the Files API is out of beta. The methods sit under `client.files`:

```typescript
import Anthropic, { toFile } from "@anthropic-ai/sdk";
import fs from "fs";

const client = new Anthropic();

const uploaded = await client.files.upload({
  file: await toFile(fs.createReadStream("report.pdf"), undefined, {
    type: "application/pdf",
  }),
});
```

Amazon Bedrock and Google Vertex AI do not support this API.